# Design note: managing a team's workspace access with the Anthropic Terraform provider

**Scope.** The provider's organization resources call the Admin API. They cover workspaces and their members, service accounts and federation rules, encryption keys, and OpenTelemetry destinations. Other parts of the Admin API, such as Developer API keys, invites, and usage reports, are called directly, so this design handles invitations and key creation outside Terraform.

**People.** Each person whose organization role is something like user or developer gets an `anthropic_workspace_member` resource. Organization admins and billing members are left out of the configuration. They hold a role in every workspace already, and the API rejects attempts to add them to a workspace or remove them from one.

**Automation.** A service account joins the team workspace through `anthropic_workspace_service_account`.

**Offboarding.** Unless deletion protection stops the destroy, destroying a member resource removes that user from the workspace, and destroying the service account link removes the account. The organization's default workspace is different for service accounts: a destroy there only resets the role to `workspace_user`. The design puts the team in a dedicated workspace so that destroying the link removes the account.

**Credential.** Terraform runs on the Claude API with a service account key scoped to the organization rather than to a single workspace. The provider regards such a key (or an organization-scoped personal key) as organization-level unless the block sets `workspace_id`, so the block sets it:

```hcl
provider "anthropic" {
  organization_id = "00000000-0000-0000-0000-000000000000"
  workspace_id    = "wrkspc_00000000000000000000000"
}
```

The key now acts in the named workspace and can also manage the organization resources that accept it. Should the key be unable to use that workspace, the provider stops with an error.